Finding the active ERP connections in TRES takes one GraphQL query and a filter:

```graphql
query { integration(first: 50) { results { id integratedApp isErp connectionStatus companyName } } }
```

A row counts only if `connectionStatus == "ACTIVE"` and `isErp == true`. The API sometimes returns a null row, so any result with an empty `integratedApp` is dropped. This check opens the workflow of tres-invoice-bill-matching, the TRES Finance plugin skill for Claude Code that matches ledger transactions to ERP invoices and bills.